Moving vault credentials out of the database of a self-hosted Claude Managed Agents server starts with naming a secret manager. The choices are AWS Secrets Manager (`aws_secrets_manager`), Google Cloud's secret manager (`gcp_secret_manager`), Azure Key Vault (`azure_key_vault`) and HashiCorp Vault (`hashicorp_vault`). Until an operator selects one of the four, the database remains the place where those credentials are held, because nothing is chosen by default. The key that takes the value is `secret_store.type`.